**I'm new to the Common Room plugin. Do I need a special command to get contact-actions going, or can I just say what I want?**

Ordinary requests are what the contact-actions skill lists as its triggers. Its description names phrasings such as "put everyone who [signal] into [sequence]", "enroll [contacts] in [sequence]", "push [segment] to the call list", "run a call blitz on [signal]" and "export [contacts] to Salesforce", where the bracketed parts stand for your own signal, contacts, segment or sequence. Two follow-up questions are listed as well: "did that go through" and "why did [contact] fail". Those last two apply once a run has already happened and you want to know its outcome.